`workspace_ids[]` can appear more than once in the same request to `/v1/organizations/usage_report/messages`, and so can `api_key_ids[]`. Each occurrence carries one ID, and the two filters can be used together:

```text
api_key_ids[]=apikey_01Rj2N8SVvo6BePZj99NhmiT&api_key_ids[]=apikey_01ABC123DEF456GHI789JKL&workspace_ids[]=wrkspc_01JwQvzr7rXLA5AGx3HKfFUJ&workspace_ids[]=wrkspc_01XYZ789ABC123DEF456MNO
```

That string filters on two API keys and two workspaces. It applies to the usage endpoint of Claude Platform's legacy Usage and Cost API, which is supported for Claude Console organizations.